An accountant who codes occasionally wants to try building a wiki from deal documents, but setup steps tend to trip him up. Working in the `managed-agents/knowledge-wiki` directory of Anthropic's `claude-quickstarts` repository, he asks Claude to walk him through getting it ready.

That directory holds the knowledge-wiki quickstart, a Claude Managed Agents example, and its `CLAUDE.md` file gives agent guidance for this request. It tells Claude to read `skill.md` in the same directory and follow it step by step. The instruction is explicit: "Do not improvise the setup — the SDK version, the SEC user-agent, and the fetch order all matter." The accountant's walkthrough is therefore meant to follow the order written in `skill.md`, with no substituted steps. The setup prepares the notebook `distill_documents_into_knowledge_wiki.ipynb`, which he then runs.